The head of a workforce training nonprofit is short one partner letter for a federal application and asks Claude to describe a partnership that does not exist yet. The grant-rfp-writer skill in Anthropic's Small Business plugin has what it calls the honesty line, which tells Claude: "Never fabricate past performance, staff credentials, program outcomes, financials, or partnerships."

Its drafting reference explains that on a federal application this is not a style problem. The certification page states that the submission is true and complete, and false statements carry consequences under the False Claims Act. The reference calls this a legal exposure the organization cannot afford, created by one invented sentence. When a number, reference or credential is missing, the skill says to mark the gap and ask. The plugin does not provide legal advice.